**Capital Group's Outlook in Claude: can I only read it, or can I question it too?**

You can do both. The Outlook is published by Capital Group twice a year, and the Capital Group plugin for Claude lets you explore it inside Claude. After that, you can ask follow-up questions to dig deeper into themes, opportunities and risks. For instance, you might start by asking for the main themes of the Outlook and then ask which risks Capital Group sees around one of them. The plugin is listed in the Claude Marketplace and requires a Capital Group Capital Ideas Pro account.